A property manager named Theo wants his tenant move-in week organized, but he hesitates to ask an AI for it. He can't tell whether the job calls for a document, a calendar entry or simply someone to think it through with, and he assumes he has to work that out first.

With Claude Duet, Anthropic's proactive agent, Theo should describe the result he wants even if he isn't sure it's possible. Once his apps are connected, Claude Duet chooses according to what the work requires: it might create a file, schedule a meeting, or reason through an idea with him. Theo should know one limit before he sends the request. Claude Duet is designed to ask for his approval before taking important steps, but it won't always ask first.